Building a chronology of a case file (criminal files included), assessing a case's chances, analysing a pleading or statement of claim, and handling an appeal, objection, reply, response to a claim or a claim itself are tasks of Polish litigation and of proceedings before authorities. In the Lawtern plugin from the Claude marketplace, these fall to the skill named spory. The plugin's listing specifies that its answers do not constitute legal advice.